**Sequential calls within one SDK toolset**

Each browser toolset or computer toolset in the Claude Python and TypeScript SDKs (both in beta) runs its calls one at a time. When Claude issues several calls to the same toolset, they never execute simultaneously. You can't turn this behavior off. The limitation applies equally to the browser class and the computer class, in either language.